A general counsel skims a colleague's offer review and wonders whether the menu of choices at the bottom will be the same generic list for every hire, including one with a questionable non-compete.

It is meant to change from review to review. The `/hiring-review` skill in the employment-legal plugin, part of Anthropic's claude-for-legal repository on GitHub, closes with a next-steps decision tree, a set of actions the lawyer chooses among. The tree has five default branches:

1. draft the X
2. escalate
3. get more facts
4. watch and wait
5. something else

The skill calls these five "a starting point, not a lock-in" and tells Claude to customize the options to what the review just produced. For the general counsel's hire, the branches should therefore reflect that review's findings rather than repeat the defaults unchanged. The lawyer still picks the branch.